**Q: I'm brand new to this and my company uses Amazon Bedrock. Do I have to work out the whole Claude Code connection on my own?**

No, there is a guided route. Claude Code 2.1.92 (April 4, 2026) added an interactive Bedrock setup wizard. To reach it, go to the Claude Code login screen and select "3rd-party platform".

As released, the wizard guided users through four things:

- AWS authentication
- region configuration
- credential verification
- model pinning

A comparable wizard for Google Vertex AI arrived a few days later in version 2.1.98 (April 9, 2026), under the same "3rd-party platform" choice. If you can't find the Bedrock wizard, run `claude --version` to confirm that your install is 2.1.92 or newer.